`Authorization: Bearer` is how Claude Desktop sends the user's credential when it calls `GET /api/oauth/usage`, the endpoint where an LLM gateway reports a user's limits. The gateway responds with the limits of that user. Claude Desktop 19.56994.0 or later also sends the headers that the administrator has configured. Users who authenticate with a static API key or the `x-api-key` auth scheme don't trigger this request, because Claude Desktop doesn't request limits for them.